**Source-specific keys in Claude Code managed settings**

A few Claude Code managed settings keys are tied to particular sources, unlike the policy keys that every delivery mechanism carries. They fall into three groups:

- Delivery controls: `policyHelper`, `wslInheritsWindowsSettings`, and `managedSourcesBehavior`
- Gateway login keys: `forceLoginGatewayUrl`, `gatewayInternalNetworks`, `inferenceIdpOidc`, and the `"gateway"` value of `forceLoginMethod`
- Sign-in keys: `enforceAnthropicSignIn` and `allowedAdminConsoleOrgUUIDs`

The Scope line of each key's settings reference entry names the sources it is tied to.